`content_block_start`, one `content_block_delta` and `content_block_stop` make up the full event sequence for a streamed `compaction` block in the Claude Messages API. That block holds the summary written by threshold compaction, a beta feature (header `compact-2026-01-12`) that condenses older context once input tokens reach a trigger. The lone delta has type `compaction_delta` and contains the complete summary. Text blocks differ here: a summary has no intermediate streaming, so a client gets no partial pieces to assemble.